Ruben is testing work-account sign-in for Claude at a shipping company, and the attempt that involves entering a short code keeps getting stopped. He traces it to an existing Conditional Access policy in the tenant that blocks the device-code authentication flow.

Claude Desktop on 3P (third-party) with Microsoft Foundry uses device code by default, but its browser flow avoids the problem. Conditional Access policies that block the device-code authentication flow do not apply to the browser flow. It also completes sign-in without **Allow public client flows**, a setting that the device-code and broker flows both require.

To switch, Ruben sets `inferenceFoundryAuthFlow` to `browser` in the managed configuration and adds the redirect URI `http://127.0.0.1/callback` under **Mobile and desktop applications** on the Entra ID app registration. The browser flow cannot, on its own, satisfy policies that require a compliant or managed device or token protection.